Priya runs the backend for a tutoring app, and she wants a single `catch` branch for everything that goes wrong inside the Claude client, kept apart from bugs in her own code.

The Anthropic SDK for TypeScript is designed for this. A failure that comes from SDK- or API-specific logic throws `AnthropicError` or a subclass, so callers can catch the SDK's failures in one place. When the failure is an API failure, the thrown value is an `APIError` or a subclass of it.

One case affects her streaming code. An error event in a stream throws a plain `APIError` with no status. The repository's CLAUDE.md explains that such an event arrives after a 200 response, so it never gets the class for a status or a code. Priya tells those failures apart by the `error.type` in the event.